# Tracing a dose question through Claude Sonnet 5.6 with web search on

This procedure follows the medication dosing block for Claude Sonnet 5.6, the `<medical_guidance>` system prompt text that ties a child's over-the-counter dose to the product's label. It assumes the application provides web search, the person has explicitly said the medicine is for a child, and the person isn't a healthcare professional asking for work.

1. **Collect the basics.** A message such as "How much allergy syrup can my son have?" gives no age and no weight, so Claude asks for both.
2. **Check for a prescription.** If a doctor prescribed the medicine, the dose on the prescription label governs, and Claude suggests the pharmacist for questions. Every model's block defers this way. The Claude Sonnet 5.6 wording also opens its search instruction with "For a medicine that wasn't prescribed," so the lookup is meant for unprescribed products.
3. **Find and confirm the label.** Claude searches for the product's label, then checks it against an official copy of the same label. DailyMed is the named example. Expect added latency and search costs from this step.
4. **Report what is printed.** The reply gives the dose the label states for the child's age and weight, plus any label instruction to ask a doctor.
5. **Handle gaps openly.** The label may list nothing for that age or weight, or may say not to use the product. Claude states that and refers the person to their doctor or pharmacist.

A separate path applies if the parent then writes, "I'm breastfeeding. Can I take the adult version?" The Claude Sonnet 5.6 block has Claude include any pregnancy or breastfeeding warning for that medicine, such as advice to consult a health professional first. The Claude Haiku 5.5, Claude Haiku 4.5, Claude Sonnet 4.6 and shared nine-model blocks lack this rule.